Beatriz's pull request has a "looks good" comment from a teammate and a GitHub approval from a contractor, yet the **Claude Approvals** check still waits for reviewers.

Claude Approvals can count an approval when an account with write access gives it in one of two ways: a GitHub review, or a comment with the command below.

```text
@claude approve
```

The teammate's remark is neither, and the contractor's account lacks write access. The approval also has to be on the latest commit, or on an earlier commit that still counts. After a push, an approval that GitHub hasn't dismissed can count if the diff's text matches the approved version. If the text differs, earlier approvals can stop counting, and the policy's `reuse` key is the way to keep some of them.

Beatriz asks her teammate, who has write access, to post the command on the current commit.